Being asked to approve a Microsoft 365 change in Claude despite **Auto** mode or an **Always allow** tool setting can happen on Team and Enterprise plans, where Claude may still prompt before it changes something. Your range of approval options for the Microsoft 365 connector may be narrower on these plans as well, because an Owner or Primary Owner is able to restrict them.